An engineer cleaning up old Google Cloud KMS keys should first find out whether any of them protects data in Claude. If one does and it gets deleted, recovering that data is beyond what Anthropic can do. Keys in this role are called customer-managed encryption keys (CMEK). The loss applies equally to a key attached to a Claude Platform workspace and to a key added to a Claude Enterprise organization.